# Troubleshooting: variables on Windows in the Claude Desktop Code tab

## A `PATH` change made in PowerShell has no effect

**Symptom:** You added a folder to `PATH`, the list of folders the system searches for programs such as `npm`, in your PowerShell profile. A local Code tab session still doesn't see it.

**Cause:** Claude Desktop on Windows does not read PowerShell profiles.

**Fix:** Set `PATH` in your Windows user or system environment variables. Quit Claude Desktop, reopen it, and try again.

## Where to set `CLAUDE_CONFIG_DIR` or `CLAUDE_CODE_TMPDIR`

**Situation:** You were about to add one of these to a saved local environment, the environment selector entry where ordinary variables for local sessions go.

**Fix:** These two variables follow separate instructions. Put them in one of the places used for dev server variables. On Windows that means your user or system environment variables. The local environment editor, opened from the gear icon on the entry for your own computer, also works on any platform when it is available. On macOS and Linux, the equivalent place is the shell profile. Whichever you use, quit and reopen Desktop afterward.

## The project expects Linux tools and Linux paths

**Situation:** Your toolchain is installed in a Linux distribution under WSL 2 on your Windows machine.

**Fix:** Start the session with the **WSL** environment, which is available on Windows. Claude then runs inside the WSL 2 distribution on your machine and works with its Linux toolchain and native paths.